`client.beta.environments.create` creates an environment for Claude Managed Agents in the Python SDK's beta namespace. Its `config` argument sets the environment type and the networking mode. This call produces a cloud environment with limited networking:

```python
environment = client.beta.environments.create(
    name="fraud-review-env",
    config={"type": "cloud", "networking": {"type": "limited"}},
)
```

The Claude Cookbook's MongoDB Atlas fraud-review recipe chooses limited networking so that the agent reaches MongoDB only through the host-side round-trip. In that round-trip, the agent calls a custom tool and the application's own process runs the database work and returns the result.